Human judgment once covered 70% of the work in calculating pre-injury average weekly earnings, the number behind an injured worker's weekly payments; at DXC Technology that share has fallen to 20%. Bill Pieroni of DXC predicts it "gets whittled to nothing" in time, and he treats the feedback loop as what matters, saying "Every decision and outcome becomes the signal for the next one." Anthropic's customer story ties the drop to DXC's workers' compensation Smart App, a single-job agent on Claude.